**`claude-opus-5-5` as the base model of a MongoDB RAG system**

`claude-opus-5-5` serves as the base model, the one that generates the response, in the March 2024 Claude Cookbook tutorial on retrieval-augmented generation (RAG) with Claude and MongoDB. Before Claude is called, the Python code accepts the user's query as a string, embeds it with the VoyageAI embedding model, and runs a vector search with that embedding to fetch relevant information from the knowledge base of tech news articles. The query and the retrieved context are then submitted together to `claude-opus-5-5`.